**How to review before the final assessment in "Claude with Amazon Bedrock"**

The Claude Academy course "Claude with Amazon Bedrock" ends with a final assessment quiz and has a completion badge. These steps organize a review around the course's own structure.

1. **Count your quizzes.** The total is 8. Seven are topic quizzes, on working with the API, prompt evaluations, prompt engineering, tool use, Retrieval Augmented Generation, features of Claude and the Model Context Protocol. The final assessment is the eighth.

2. **Revisit "Prompt evaluations".** Reread the lessons on prompt evaluation and a typical eval (evaluation) workflow, then generating test datasets and running the eval. Grading is split into a model-based lesson and a code-based lesson, so go over both.

3. **Sort the "Model Context Protocol" (MCP) lessons by theme.** Client topics include MCP clients, implementing a client and prompts in the client. Definition topics include defining tools with MCP, defining resources and defining prompts. Project setup, the server inspector and accessing resources make up the rest, along with the introduction and an "MCP review" lesson placed just before the quiz.

4. **Give "Agents" its own pass.** No topic quiz is attached to this part, which leads straight to the final assessment. It covers Claude Code in action, enhancements with MCP servers, parallelizing Claude Code and automated debugging, followed by Computer Use, how Computer Use works and qualities of agents.

5. **Take the final assessment quiz.**